**Surely the order of my `#include` lines can't matter for the Zoom Meeting SDK on Windows?**

It does matter. According to the Windows Meeting SDK skill of the partner-built Zoom plugin, in Anthropic's knowledge-work-plugins repository, the wrong order produces build errors. `<windows.h>` must be first. `<cstdint>` must be second, because the SDK headers use `uint32_t`. Any other standard headers follow, and `<zoom_sdk.h>` comes after them:

```cpp
#include <windows.h>      // MUST be first
#include <cstdint>         // MUST be second (SDK headers use uint32_t)
// ... other standard headers ...
#include <zoom_sdk.h>
```